**Activity Feed: not every attestation has an activity**

The Activity Feed of the Compliance API leaves some Security posture changes unrecorded. This has two consequences for anyone who stores its attestation activities. First, an attestation on a security control can predate the earliest activity that the feed holds for that control. Second, and only rarely, a change produces no activity whatsoever. A gap in your stored events is therefore not always something a later read of the feed will fill.